Tokens from a logistics firm's deployment system always begin the same way: project name, then environment, then a job identifier that changes. An engineer put only the leading part into a Claude API access rule, and the jobs weren't matched.

The field involved is `subject_prefix` on a Workload Identity Federation rule. It compares against the subject, the part of an identity token that says who the workload is. Without a trailing `*`, the value must equal the whole subject, so the engineer's partial value needs a `*` at the end.

A `subject_prefix` suits issuers that always write the subject in one format, and it should name the organization or project along with the branch or environment. GitHub Actions writes its subject in more than one format, so matching on `claims` is the approach for rules there.